**My test for the Claude API's Workspace member lookup expects `type` to equal `"WorkspaceMember"`, since that's the name of the object. Is that the right value?**

No, change the expected string. `WorkspaceMember` is the name of the object that the Claude API's Get Workspace Member endpoint returns, but the `type` field in the example response holds `"workspace_member"`, in lowercase with an underscore:

```json
{
  "type": "workspace_member",
  "user_id": "user_01WxYzAbCdEfGhJkMnPqRsTu",
  "workspace_id": "wrkspc_01AbCdEfGhJkLmNpQrStUvWx",
  "workspace_role": "workspace_admin"
}
```

Don't confuse it with `workspace_role` either. That separate field carries the user's role in the Workspace, which is `"workspace_admin"` in this example.